**Which extension wins in Claude Desktop on 3P**

Extensions in Claude Desktop on third-party (3P) can come from three places, and the app ranks them in a fixed order. Anything a user adds sits at the bottom and yields to what the organization provides. Above user additions are the organization's plugins. At the top, ahead of even those plugins, are the managed MCP servers that the administrator has added for users.